A wait of a few minutes is to be expected after asking for one blog post to be turned into a carousel, a thread, emails and other formats all at once. Each of those deliverables is built separately, so the full set can need more time than an ordinary request. Anyone giving Claude on Claude.ai a task that produces several files should allow for that extra time.